Starting a discussion on Tumblr, prompting a community or replying to an ask are drafting jobs covered by one of the 14 Agent Skills in a plugin for Claude. The replies are for authorized Tumblr asks, and the drafts keep respectful boundaries. In the Claude marketplace listing for "Tumblr Posts Skills - Automations.app", this skill appears under the name tumblr-community-conversation.